429 `rate_limit_error` is the one Claude API error whose retryability depends on its cause. When the cause is too many requests, a retry is appropriate. When the cause is a monthly spend cap, the error is not retryable. Both cases share the status code and the error type, so neither value by itself tells a client whether to send the request again.